A mid-career analyst in a city's security office hears that his department is considering an AI tool. He wants to know what part he would play and how his daily work might be meant to change.

One place he can look is Anthropic's webinar "Best Practices for Government: Cyber Defense and Incident Response with Claude," set for January 27, 2027, 9:00 to 9:45 AM PT. Anthropic announced it as showing how security analysts can use Claude in three ways: to build on their skills, to start investigations with more context, and to focus on the decisions that need their expertise. Each of the three describes something the analyst does with Claude. Anthropic's reason for this focus is that teams are already stretched while incidents are rising. Attendees were promised best practices and actionable takeaways to try with their own team.